**New to Claude API user profiles. What does each field in `external_user_details` mean when I get a profile back?**

A beta user profile records an entity your platform serves, and this object holds what your platform stated about it, unverified by Anthropic:

- `account_status`: the entity's account on your platform, `active`, `suspended` or `blocked`.
- `entity_type`: `individual`, `business`, `non_profit` or `government`.
- `country`: an ISO 3166-1 alpha-2 code, such as `US`.
- `email_hash` and `name_hash`: hashes of the entity's email address and name, computed by your platform.
- `onboarded_at`: when the entity opened its account with your platform, in RFC 3339 format (UTC).
- `reference_id`: your platform's own reference for the entity.

Each field is `null` until supplied. The legacy `user-profiles-2026-03-24` and `user-profiles-2026-08-18` beta headers omit the object.